**What a script can see at the end of a turn**

Marta builds internal tooling and wants a script that reports on each finished Claude Code response. Before writing it, she needs to know what data the script will receive.

A Claude Code `Stop` hook runs when the main agent has finished responding. A command hook reads its JSON input on stdin, and an HTTP hook gets it as the POST request body. Besides the common input fields that hooks share, `Stop` input adds four fields: `stop_hook_active`, `last_assistant_message`, `background_tasks` and `session_crons`. The `hook_event_name` is `"Stop"`.

```json
{
  "session_id": "abc123",
  "transcript_path": "~/.claude/projects/.../00893aaf-19fa-41d2-8238-13269b9b3ca0.jsonl",
  "cwd": "/Users/...",
  "permission_mode": "default",
  "hook_event_name": "Stop",
  "stop_hook_active": true,
  "last_assistant_message": "I've completed the refactoring. Here's a summary...",
  "background_tasks": [],
  "session_crons": []
}
```

The four fields tell Marta whether a stop hook already continued the turn, what Claude last said, which tasks are in flight, and which wakeups are scheduled.